**Q: Quick summary, please: what controls does Anthropic lay out for Claude's work at investment firms?**

Anthropic's guide "The AI investment firm" names five:

1. **Access follows existing permissions.** Through connectors a person signs in to, Claude reaches only what that person can.
2. **Exact calculations run as code.** Limit checks, fee calculations and reconciliations run as deterministic code that can be tested and audited.
3. **Agents stay out of production paths.** Agents investigating execution problems have read-only access and propose fixes as pull requests.
4. **A person signs off.** Someone reviews and approves work before it goes to a client, gets filed or is acted on.
5. **Everything is recorded.** Prompts and responses go to the firm's compliance archive.